**On call, Azure service can't reach Claude, token exchange says 401. Give me the triage order.**

Start in the Claude Console. When Workload Identity Federation rejects a Microsoft Entra token, the response is an opaque `401` `authentication_error` whose message is `Authentication failed`. The deny reason appears on the authentication history page:

```
https://platform.claude.com/keys/workload-identity?tab=history
```

Next, decode the Entra token and work through the four most common Azure-side causes:

1. Issuer mismatch: the registered `issuer_url` differs from `iss`.
2. Token lifetime: the span from `iat` to `exp` exceeds `max_jwt_lifetime_seconds` (managed identity tokens need `86400`).
3. Audience mismatch: the rule's `audience` differs from `aud`.
4. Claim name mismatch: the rule matches a claim the token doesn't carry.